Picking up on small nuances in documentation and following the conventions and semantics of Diode Computers' toolchain were two areas where Anthropic found differences between models that generated circuit board reference designs. In the blind evaluation it reported on December 12, 2025, one model was more likely than the others tested to catch those nuances and was better at keeping to the toolchain's conventions. That model was Claude Sonnet 4.5.